Design-space-explore, the CAD variant-generation skill in Anthropic's Claude for Manufacturing plugin, tells Claude to verify after each variant that the model actually regenerated without error before recording it as successful. The concern is a silent failure, in which the CAD tool still produces a geometry but not the one the parameters describe. The skill rates that outcome as worse than an explicit failure, since nothing downstream will know to distrust the result.